**Q: We can't read the flagged message behind one of our Safety Cases because the Safety Cases API keeps erroring. I assume we can hold off on responding until the read works?**

No. You should respond to the Safety Case within its 7 days even when the message read (the request to read the flagged message) never succeeds. Use that time to investigate through another channel. For a workspace with a Case bucket, look there for the message's Transcript, whose location appears in the Safety Case file under `transcripts[].object_key`. Without a Transcript, work from your own logs. The 7-day window is the same in both situations.